The maintainer of a payments library has a backlog of confirmed security bugs that grows each week, and his last fix missed the same mistake in another function. Anthropic's cybersecurity page names the first half of this problem as the reason for its patching feature: "Findings now arrive faster than teams can fix them."

Patching is available in Claude Security and as the open-source Patching skill. Anthropic describes three steps. Claude traces each finding to its root cause. It then locates sibling call sites, the other places in the code that have the same flaw. Finally it writes a minimal diff, a small set of code changes, together with a regression test that guards against the flaw's return. The diff and test are written for the team to review.